Tomás builds internal tools for a logistics firm, and his view in the email agent demo (`anthropics/claude-agent-sdk-demos`) needs more than drawing: at times it must read stored data, start an action or write a log line. He was about to build his own server routes for each of these.

The email agent's UI State and Components Specification lets components access backend operations through lifecycle hooks, if needed, using `ComponentContext`. This TypeScript interface bundles what Tomás was planning to write:

```typescript
interface ComponentContext {
  uiState: {
    get<T>(stateId: string): Promise<T | null>;
    set<T>(stateId: string, data: T): Promise<void>;
  };
  triggerAction(templateId: string, params: Record<string, unknown>): Promise<ActionResult>;
  notify(message: string, type?: 'info' | 'success' | 'warning' | 'error'): void;
  log(message: string, data?: Record<string, unknown>): void;
}
```

`uiState` reads and writes the persistent state by ID, `triggerAction` runs an action by its template ID and resolves to an `ActionResult`, and `notify` and `log` handle notifications and logging.